Working from a train, Sofia loses her link to a remote design-system service several times during one Claude Code session. Only the first dropout was followed by a slow reply, which puzzles her. Her session runs without tool search, so MCP tool definitions load upfront.

A remote MCP server that reconnects automatically after its connection drops keeps its tool definitions unchanged, and the prompt cache (saved processing of the conversation) is normally kept. The exception explains her pattern. A request sent while the server is reconnecting can add the `WaitForMcpServers` tool if the conversation hasn't listed it yet, and that new definition invalidates the cache once.

From then on, `WaitForMcpServers` stays listed for the rest of the conversation. Sofia's later reconnects had nothing new to add, so her cache survived them.